A ski school's booking system completes lesson sign-up PDFs with a bundled Python program that takes three arguments. The developer never wrote down what they are or in which order they go, so the instructions give Claude no command to follow.

In an Agent Skill, a directory of `SKILL.md` instructions and executable scripts, each utility script can be documented briefly with a one-line purpose and the exact command. A PDF form Skill's entry for its filling script looks like this:

````markdown
**fill_form.py**: Apply field values to PDF

```bash
python scripts/fill_form.py input.pdf fields.json output.pdf
```
````

The first line states what `fill_form.py` does. The command gives the path, written with a forward slash, and the argument order: `input.pdf`, `fields.json`, `output.pdf`. Claude can run the script through bash from this entry without loading the code into context.